**A tool's domain list is not the only filter**

Listing a site in a tool's `allowed_domains` does not guarantee that a Claude Managed Agents (beta) agent can use it, since the organization's domain restrictions must be satisfied as well. An administrator may also have switched web search or web fetch off entirely. In that case the agent receives an error result for the call, and the session keeps running. Both controls apply inside sessions, and both are set on the Capabilities page of the Claude Console.